From a second AWS account, a theater ticketing company's reporting role named `anthropic-efs-reports` gets access denied on every call to one bucket. It is an Amazon S3 bucket that the company holds for Enterprise Frontier Safeguards (EFS) on Claude Platform, and the role's name triggers the refusal.

An IAM role named `anthropic-efs-*` can reach such a bucket only if all three conditions hold:

- It is in the bucket's own AWS account.
- It has no path.
- Its name matches `anthropic-efs-<role_digest>-*`, where `role_digest` is 20 characters derived from `organization_id`, `user_profile_id` and `bucket_name`.

The bucket policy statements `OnlyThisStacksAnthropicRoles` and `NoAnthropicRoleUnderAPath` deny `s3:*` to all other roles so named. The reporting role fails on both account and pattern. Any role of the company's own that needs the bucket, including the one that runs Terraform, should keep `anthropic-efs-` out of both its name and its path.